**Q: How does the `k12-lesson-plan-creation` skill decide which practice problems go in a math lesson?**

It starts with a list of cases. Before writing the practice problems (`shared.p1`..`pN`), the math reference of Anthropic's `k12-lesson-plan-creation` skill tells Claude to enumerate the standard's structural cases. The list covers the full span, from the baseline case that every student must clear to the structurally hardest case, the one students most often get wrong. For the Pythagorean theorem, for instance, the hardest is the missing-leg case. Claude then writes the set so that every enumerated case is a numbered, required problem or the exit ticket. Each problem has its case named in its `teacher` facet. The skill describes this structural variety as "required, not optional."